**Q: All I have is a log of outgoing request bodies to Claude Fable 5.2, no responses. Is that enough to spot where reasoning gets invalidated?**

Yes, that is what detection starts from. Run `prefix_diff.py`, the script that compares consecutive requests in a conversation, over your log. It reads only what your harness sent, so it works whatever shape the response takes, and it finds the history edits that break preserved thinking.

The Messages API then confirms and explains the findings through three surfaces, most reliable first:

1. `input_transformations` in the response body, which needs the beta header `thinking-binding-controls-2026-08-01`.
2. The diagnosis header `anthropic-thinking-prefix-mismatch`, which is unpublished and may change or stop.
3. The 400 text in `error` mode.

Do confirm, because a client-side diff can miss things such as media bytes behind a URL.